A network engineer at a bank is locking down the endpoint that approves employees' Claude prompts. She copied Anthropic's inbound IP ranges into the firewall, some calls stopped arriving, and a teammate suggested that a correct firewall rule would make signature checks unnecessary.

The endpoint is an AI security server for Inference hooks (Claude Enterprise only). Anthropic's calls to it originate from two blocks in its published outbound IP ranges:

```
160.79.104.0/21
153.61.216.0/21
```

Those are the blocks to allowlist. The inbound ranges listed on the same page do not cover all of them.

The teammate's shortcut is unsafe. These blocks carry other Anthropic egress traffic besides Inference hooks, so an address match does not prove that a request is a real hook delivery. Allowlisting narrows exposure, and the server must still verify the HMAC-SHA256 value in the `webhook-signature` header.